OSS Scanner enrollment happens on GitHub. Anthropic's opt-in service, which scans open-source projects with its strongest models at no cost, has a repository there, and a project is enrolled through a pull request to that repository. As announced on Oct 8, 2026, the people who enroll are core maintainers, and the project they enroll needs to be an eligible one.